`release_notes` on a plugin version helps identify your upload in the Claude Platform Plugins API when the key ID in `created_by` is not enough. That happens in two cases: you do not know your key's `api_key_id`, or more than one run uploads with the same key. Compare the stored text with the text you sent, in addition to the `created_by` check. The comparison only separates uploads if the values differ, so put a value in `release_notes` that belongs to one build alone.